An organization admin who wants to block new keys scoped to the default workspace, while leaving other key creation alone, turns off **Allow creating new API keys in default workspace** in the Claude Console. To stop API key creation across the whole organization, the setting to switch off is **Allow creating new API keys**. Both controls sit on the Security page at `platform.claude.com/settings/security`.